Drafting an announcement for 200 colleagues, the IT manager at a regional bus company writes that "all our Claude work, past and future, now sits under our AWS key." An Owner has just seen **Encryption key configured.** in claude.ai.

The sentence overstates the coverage. A customer-managed encryption key (CMEK) added to a Claude Enterprise organization protects data written from the moment it is added onward, so the announcement should say that protection starts then.

It also needs a second paragraph. Adding the key turns off or changes some features for every user in the organization, and users should be told which ones changed. The AWS team needs a note as well: the key can't be removed or replaced, and if it is deleted, Anthropic can't recover the data it protects.